**If I follow "Streaming thinking summaries", I get Claude's unedited thoughts token by token, right?**

No. "Streaming thinking summaries" is one of Anthropic's examples for thinking on Claude Platform, and the text that it shows as it arrives is a summary of Claude's thinking. The raw thinking is not what streams.

A different model writes that summary from Claude's full thinking and keeps the key ideas. Changing the `display` setting won't get you past this, because no `display` value returns the raw thinking. For the rare case that needs the raw text, contact Anthropic sales at sales@anthropic.com. Billing works differently from visibility: you pay for the full thinking with any `display` value, even though you see only the summary.